Deshawn leads a small mobile team, and in one week Claude Code has stopped three things he wanted: replacing a fixture file once, downloading from the team's package registry, and the daily staging deploy. Each showed a broad label such as `[Destructive or Unwanted Actions]`.

These are policy denials from the server-side classifier in auto mode, the mode that checks tool calls instead of prompting for routine permissions. When a blocked call is what he meant Claude to do, the fix is more context for the classifier, and the kind depends on the case:

- **One call:** tell Claude to do it, naming the action and its target.
- **A trusted destination:** add the registry to `autoMode.environment`.
- **A routine action:** describe the deploy in an `autoMode.allow` entry, keeping `"$defaults"` in the list to retain the built-in rules.

After adding an entry, he asks Claude to retry.